**Troubleshooting: odd-looking hill-climbing reports**

These entries cover the HTML report and status table in the claude-api skill's eval hill-climbing workflow (`/claude-api hillclimb`). The full viewer is `build-report.mjs`; the lite builder is `build-report-lite.mjs`. The runner is the program that executes the eval cases and records their results.

*The new variant carries an `N/M cases` badge, or its case count is low.* The report was built while the runner was still appending rows, so the scores cover only the cases finished at that moment. The badge is how the full viewer signals it. The lite report gives no badge, and the lower count is the only clue. Keep that build unpublished, let the runner exit, then rebuild.

*Cost reads `$0.00` or latency reads `0.0s`.* Treat this as a bug in the runner and do not report it as an improvement. The same verdict applies when the underlying `usage` or `latency_s` fields are absent from the result rows.

*A column stayed put although the change should have moved it.* A column that fails to move the way the round's change predicts also points to the runner. It is not a finding about the change.

*A transcript shows up as one block of text.* The full viewer should render a transcript as distinct turn cards. For the lite report, the equivalent test is to open a linked trace file and see a JSON list of `{role, content}` turns. When the full viewer is available, its check mode flags the common trace-format mistakes in a flow and skips rendering:

```
build-report.mjs <flow> --check
```

Check mode belongs to the full viewer only.